Sofia wants a refused call to come back with a readable explanation. Her script prints the reason with a plain `echo`, yet sessions get an empty refusal.

A request hook on Claude Code's self-hosted Agent Proxy, the executable named `request`, answers with its exit code. Exit 0 passes the request on to Anthropic's check, as happens without a hook, and the hook doesn't need to read standard input to the end. Exit 2 blocks: the session receives a 403 whose body is what the hook wrote on standard error, or an empty body if it wrote nothing there. On exit 0 or 2, the proxy ignores standard output, which explains Sofia's missing text.

```sh
#!/bin/sh
IFS=' ' read -r method target version || exit 1
if [ "$method" = DELETE ]; then
  echo 'DELETE is not allowed' >&2
  exit 2
fi
exit 0
```